**Internal tools with a backend belong on your infrastructure**

Suppose you use Claude Code to build an internal tool, and that tool depends on a backend. The place to run it is infrastructure that you operate yourself. Claude Code does have a way to publish interactive web pages to a private URL on claude.ai, and those pages are subject to constraints on what they load. That publishing feature, called artifacts, should not be used as the home for a tool that requires a backend.